**Sandbox is enabled in my agent, running under WSL. If it fails to start, would I even find out?**

Yes, starting with Claude Agent SDK for TypeScript 0.3.341. That release added a warning for the case where the sandbox is turned on but can't start on Linux or WSL.

Where the warning appears depends on the output format. With `stream-json` output, it arrives as a message in the conversation. With any other output, it is a line on stderr. To catch it, watch the conversation messages if you use `stream-json`, and capture stderr if you don't. The warning was added for Linux and WSL specifically.